**Q: One run with latency pressure came back quicker than my baseline. Good enough to ship?**

Not yet. Two checks come first, following the Claude Cookbook notebook "Multi-agent teams under latency pressure and budgets" (Python, default model `claude-fable-5-1`). First, before acting on a faster arm, whether it uses latency pressure (one time-matters sentence) or a latency budget (a second number on the shared clock line), confirm that its answers are still good enough for your task. The notebook does not measure answer quality for you. Second, measure the timing: run each arm (no clock, pressure, budget) several times on your own task and compare wall-clock times. The dictionary returned by the notebook's `run_team` function has both values you need:

```python
result = await run_team(QUESTION, latency_pressure=True)
print(result["seconds"], result["answer"])
```

On Claude Opus 5 and earlier models, the approach is not fully tested.